**Q: I heard MCP is dropping sessions. Will that break my server, or is it backward compatible?**

It depends on whether your server relies on protocol-level session state. SEP-2567, "Sessionless MCP via Explicit State Handles" (created 2026-03-11, Final status), is a breaking change for Model Context Protocol servers that do. It removes the session concept and the `Mcp-Session-Id` header, and cross-call state moves to explicit handles: server-minted IDs, such as a `basket_id`, that the model passes back in later tool calls.

There is no single migration recipe. The path differs by server category: stdio servers with process-lifetime state, HTTP servers using `Mcp-Session-Id`, servers using the session ID for telemetry, sticky-routing gateways, and servers that bind auth artifacts to it. The SEP records the design as accepted, so check the current MCP specification for authoritative requirements.